**Claude Code connects to my MCP server at `http://localhost:8000/mcp`. The Claude app is open on the same computer, so I can paste that same URL there, right?**

No. The Claude app makes its connections to remote MCP servers from Anthropic's cloud rather than from your computer, so `localhost` is out of its reach wherever you have the app open. Your server needs a public HTTPS URL. The port works differently too: the Claude app, unlike Claude Code, connects only on the standard HTTPS port, so the URL must have no port number in it. The path stays. A server hosted at the hostname `rooms.example.com` with the default `/mcp` path is entered as `https://rooms.example.com/mcp`.